# Questions about what a Claude Tag transcript keeps

A transcript is Claude Tag's record, stored by Anthropic, of one Slack thread's, channel's, or direct message's work. It is a separate copy from what appears in Slack.

**I fixed a typo in a message Claude had read. Which version is stored?**
Both. The edit arrives as a note to Claude, and the transcript holds the earlier wording alongside the new one. Claude carries on responding.

**Does deleting my reply in a thread remove it?**
No. The transcript is unchanged, and Claude isn't told about the deletion.

**What about a file I attached and then deleted?**
The copy Claude took into the session remains with that session and its transcript.

**Is deleting the message that started the thread any different?**
Yes, in its effect on Claude. Claude stops working in the thread, and the session closes and is archived. The archived transcript still contains the deleted message. Continuing the work requires a new thread.

**A teammate's Slack account was deactivated. Do their contributions vanish?**
Nothing is deleted. Their messages in channel transcripts stay, along with their account link (the tie between their Slack and Claude accounts) and their direct-message conversations and notes. Claude no longer responds to that member.

**Do that teammate's routines stop?**
Routines are scheduled or run-once tasks, and deactivation doesn't end them. The ones the member created in channels keep running. The ones they set up in one-to-one direct messages keep running until they're removed from your Claude organization.